Extended thinking (thinking type `"enabled"` with `budget_tokens`) depends on how the current assistant turn begins. When the turn in progress doesn't start with a thinking block, the Claude API serves the request with thinking off and raises no error. Two situations cause this: application code drops the thinking block during a tool loop, or the request ends with a prefill.